# How to attach an AWS KMS key to a Workspace on Claude Platform on AWS

A customer-managed encryption key (CMEK) is attached to a Workspace through the `external_key_id` parameter of Update Workspace. Data stored for the Workspace is then encrypted with that key.

1. **Confirm that CMEK is enabled** for the organization, since the field requires it.
2. **Check the key.** The organization's own key must be a single-Region key located in the same Region as the Workspace. A key that lives outside the Workspace's AWS account can be attached only by updating an active Workspace.
3. **Be sure of the choice.** The field is write-once, so the key can't be detached or replaced afterward.
4. **Send the key's ARN.** On Claude Platform on AWS, the ARN is the value for an AWS KMS key:

```bash
curl https://aws-external-anthropic.$AWS_REGION.api.aws/v1/organizations/workspaces/$WORKSPACE_ID \
    -H 'Content-Type: application/json' \
    -H 'anthropic-version: 2026-10-21' \
    --aws-sigv4 "aws:amz:$AWS_REGION:aws-external-anthropic" \
    --user "$AWS_ACCESS_KEY_ID:$AWS_SECRET_ACCESS_KEY" \
    -H "x-amz-security-token: $AWS_SESSION_TOKEN" \
    -H "anthropic-workspace-id: $ANTHROPIC_AWS_WORKSPACE_ID" \
    -d "{\"external_key_id\": \"$KMS_KEY_ARN\"}"
```

5. **Read the response.** On this platform the key is validated against the Workspace at the moment of attachment, so a problem with the key policy comes back as an error on this very request.

Besides the general HTTP errors, Update Workspace puts specific codes in `error.details.error_code`. Those that name keys are `external_key_validation_failed`, `external_key_validation_timed_out` and `key_profile_mismatch`, each with HTTP 400, and `external_key_changed` with HTTP 409. A script should also expect `access_transparency_required`, `user_profile_not_found` and `workspace_policy_violation` (400), and `sandbox_egress_restricted` (403).